**Can I keep memory on in Claude but have one conversation where it doesn't know anything about me? I still want to find that chat later.**

Yes. The Claude apps (web, Claude Desktop and the latest Claude Mobile) let you leave memory enabled for your account and switch it off for one chat. In that chat, Claude ignores what it remembers about you, doesn't look through your past chats, and adds nothing to memory.

This is different from an incognito chat, which never reaches your chat history. A memory-off chat is kept in your history, and when Claude searches past chats from one of your other conversations, it can still find it. Turn memory off from the "+" menu before sending the first message.